**Q: I'm new to Anthropic's Terraform provider repo and found a tool called tfcompat. What does it actually do?**

`tfcompat` lives in `tools/tfcompat` of the GitHub repository anthropics/terraform-provider-anthropic, and it compares two builds of the provider. You invoke it as `tfcompat OLD NEW`, where OLD and NEW are two checkouts of the provider's code. It reports every configuration or state that the provider built from NEW treats worse than the provider built from OLD. To do that, it hosts both providers offline, generates Terraform workspaces, and has Terraform validate and plan those same workspaces under each provider. The repository uses it as the breaking-change check that the `breaking-changes` CI job runs on every pull request.